# Worked example: the first steps on a system labelled `billing`

A team wants to study an old billing application with the Code Modernization plugin for Claude Code, one command at a time. They choose the label `billing`, which fits the rule that a name uses letters, digits, `-` and `_`, and run preflight:

```
/code-modernization:modernize-preflight billing --source <path to your code>
```

Nothing is copied. The `--source` option places a link at `legacy/billing`, so the repository stays where it is. Preflight, whose full form is `modernize-preflight <name> [target-stack] [--source <path>]`, then tests readiness: it proves that a build works and looks for missing source. It also puts five questions to the team, about whether this is the whole system or a slice, whether it can build and test here, whether custom build tooling exists, whether anyone tried before, and whether anything is off limits. Following the README's advice, an engineer who knows how the system is built and run answers them.

The command closes with a "next step" line. The team goes on to `modernize-assess billing`, which reports inventory, complexity, debt, security and a recommended pattern, and then `modernize-map billing`, which shows dependencies, data flow, entry points and business flows on an interactive map. Had they owned many systems, `assess --portfolio <parent-dir>` would have ranked them on a single page.

They stop there, which the plugin allows after any step. Preflight, assess and map are steps 1 to 3, after `modernize` at step 0. Still ahead are `modernize-extract-rules` (4), `modernize-review` (4b), `modernize-brief` (5), a build by `uplift`, `transform` or `reimagine` (6), `modernize-verify` (7) and `modernize-harden` (8). To resume later, they run:

```
/code-modernization:modernize-status billing
```

It shows where the work stands and the exact command to paste.